New instructions or a different tool set can reach a running Claude Opus 5.6 conversation without edits to earlier content and without losing prompt cache hits. Tools are added or removed in a system message, a beta capability that requires the platform's beta header. Instructions arrive in an appended `role: "system"` message where the platform supports it. Timing matters for apps on Claude Sonnet 5 or Claude Opus 4.7, 4.6, 4.5, or 4.1: those models lack support for such messages, so ship the change together with the model switch.